A gym membership app receives a furious message: three paragraphs of anger, with a double charge mentioned near the end. The developer wants the router, which calls the Claude API with `claude-haiku-5-5`, to send it to billing rather than react to the tone.

Dissatisfied customers are an expected edge case in ticket routing, since the model might prioritize addressing the emotion over solving the underlying problem. The fix is to give Claude directions in the classification prompt on when to prioritize customer sentiment and when not to. If the gym wants routing based only on the request, this instruction fits:

```
Ignore all customer emotions. Focus only on analyzing the intent of the customer's request and what information the customer might be asking for.
```

If sentiment should matter for some tickets, the developer states in the prompt which ones those are.